**Submit an array of requests now, collect the answers later (Rust)**

A job that summarizes several plays through Claude's Message Batches API may need as long as 24 hours to finish, so the program should record the batch's `id` right after submission. That ID is what later status checks and result reads use. In the Anthropic Rust SDK, submission means gathering `BatchCreateRequest` entries into a collection, such as an array, and handing it to `create` on the batches handle.

```rust
let batches = client.messages().batches();
let requests = [hamlet_entry, macbeth_entry]; // BatchCreateRequest values
let batch = batches.create(requests).await?;
println!("Created {}", batch.id);
```